**Is there anything in the Claude marketplace for researching companies and markets?**

Yes. LMTY Skills is a plugin in the Claude marketplace, where it is listed under the name `competitive-skills-by-lmty`. It provides AI skills for company and market research. The listing names four kinds of work that these skills cover: looking into any company, following how your market and your competitors are moving, getting ready for competitive deals, and seeing what people say about you in public. Note that the display name, LMTY Skills, differs from the marketplace name, so both refer to the same plugin.